Two older request patterns get rewritten by `/claude-api migrate`, the `claude-api` Agent Skill's subcommand for switching to a newer Claude model. Budget-based thinking is converted to adaptive thinking as a breaking parameter change:

```text
thinking: {type: "enabled", budget_tokens: N}  →  thinking: {type: "adaptive"}
```

Assistant-message prefill, where the code supplies the start of Claude's reply, is converted to structured outputs where applicable.